Two pieces of text appear, in a fixed order, when an organization's AI security server denies a Claude Enterprise user's request through Inference hooks. First comes the reason specific to that request, which the server supplies in the verdict's `deny_reason` field. After it comes the administrators' standing message, such as a contact or a place to ask for an exception; where none is configured, a built-in default tells the user to contact the administrators. Together the two pieces form the blocked-by-policy message.